**Where a migration's manifest, map and rules are stored**

Translation in Step 3 takes a work manifest as input, and that file comes from `scripts/make_manifest.py`, run as the closing action of prompt 01 during Step 1. The same step copies the rulebook from `templates/`, while prompt 02 builds the gap inventory. The `scripts/depmap_*` scripts generate the dependency map.

```
migration/RULEBOOK.md
migration/inventory.tsv
migration/manifest.tsv
migration/depmap/edges.tsv
migration/depmap/order.txt
migration/depmap/cycles.txt
```

These locations are set in the CLAUDE.md of Anthropic's Claude Code Migration Kit.